**`capability_rejected:` tokens in the Claude apps gateway**

A `capability_rejected:` token is what the Claude apps gateway shows a developer when a non-Anthropic upstream returns a `400` or `413` in the provider's own shape. If the gateway can't classify the rejection, the text is `upstream rejected the request` on a `400` or `request too large for this upstream` on a `413`. Errors in Anthropic's standard error envelope keep their own message, such as `prompt is too long`; Claude Platform on AWS, Agent Platform, and Microsoft Foundry return that envelope for model API rejections. Keeping or replacing the message requires gateway v2.1.233 or later.